**Sending a local image from the command line without encoding it by hand**

A JPEG on disk can reach Claude through `ant messages create <<'YAML'` with no separate base64 step. The image block in the YAML request still declares a `base64` source and a media type, but `data` names the file, and the `ant` CLI does the encoding. What triggers that is the `@` prefix before the path, which auto-encodes binary files as base64.

```yaml
- type: image
  source:
    type: base64
    media_type: image/jpeg
    data: "@./vision-example.jpg"
```